"We pay per use with our own keys, so nothing is stored, right?" The developer saying this maintains an aquarium-supply storefront and has just pointed Claude Code at a pay-as-you-go API key from the company's Commercial organization.

The key type alone does not settle it. Claude Code used this way is covered by zero data retention when the organization holds a Legacy ZDR arrangement for the Claude API. Under that arrangement, prompts and responses are not stored at rest after the response is returned, except where needed to comply with law or combat misuse. To learn whether the arrangement exists, the developer checks the contract terms or asks the Anthropic account representative.

One exemption survives even with Legacy ZDR in place: if metrics logging is enabled in Claude Code, productivity data such as usage statistics may be retained.